**Q: If Claude Desktop on 3P drops from the broker to the browser, that gets around our Conditional Access rules, doesn't it?**

No, Microsoft Entra Conditional Access policies apply to the browser sign-in too. That matters in two cases before you enable `browserFallback`, the option that lets gateway (`inferenceGatewayOidc`) and Amazon Bedrock (`inferenceIdpOidc`) sign-ins use the browser when the OS identity broker can't do the job.

Where a policy requires a compliant or managed device, the user's default browser has to be integrated with device identity. One example is Microsoft Edge signed in with the work account on an Entra-joined Windows device. Where a policy requires token protection, keep `browserFallback` off. The option works in Claude Desktop 19.28495.1 or later.